`item.CustomID` identifies which request a batch result belongs to in the Anthropic C# SDK. Its value is the `CustomID` string set on the request when the batch was created, such as "req-1". The property matters because the Claude Message Batches API can return results in any order, so an item's position in the stream does not say which request produced it.

```csharp
await foreach (var item in client.Messages.Batches.ResultsStreaming(batch.ID))
{
    Console.WriteLine(item.CustomID);
}
```